`oauth_conditional_access` moves between two decision-table rows across two sample runs of the Compliance API's daily Security posture check. Run 1 is the first run for the organization: nothing is stored, and the response has an `attestation` with `state` `review_due`. That fits row 10, Look into, so you store a placeholder (a stand-in for the missing activity) at once with no review. In run 2 the response is unchanged but is compared with the placeholder, which fits row 5, Expected. You act once on `review_due`.